Each time Priya, a nursing instructor, needs a new handout, she opens a blank chat and types two lines about the topic. The results ignore everything she previously told the AI about her students and her course goals.

Claude Academy's AI Fluency for Educators course handles this under Description, one of the 4Ds alongside Delegation, Discernment and Diligence. When creating materials, Description means drawing on the course context already established with the AI and adding the specific requirements of each material. A key takeaway of Lesson 4 is that established context makes each new workflow better than starting fresh. Priya should therefore begin from her existing course design conversation, or a summary of it, and then add what is particular to this handout. For a study guide, that includes how her students typically study and whether it is for independent study or guided review.